**Code review: federated credentials in an Anthropic Python SDK client**

The change moves a service onto Workload Identity Federation (WIF), where a JWT from our identity provider is exchanged for a short-lived Claude API token.

```python
from anthropic import Anthropic, WorkloadIdentityCredentials, IdentityTokenFile

client = Anthropic(
    credentials=WorkloadIdentityCredentials(
        identity_token_provider=IdentityTokenFile(
            "/var/run/secrets/anthropic.com/token"
        ),
        federation_rule_id="fdrl_...",
        organization_id="00000000-0000-0000-0000-000000000000",
        service_account_id="svac_...",
        workspace_id="wrkspc_...",
    ),
)

message = client.messages.create(
    model="claude-opus-5-6",
    max_tokens=1024,
    messages=[{"role": "user", "content": "Hello, Claude"}],
)
```

**The explicit form is valid.** `WorkloadIdentityCredentials` goes in the `credentials` argument, and `IdentityTokenFile` points at the file holding the provider's JWT. Each token exchange carries the federation rule ID (`fdrl_...`, the rule that maps our JWTs to an identity), the service account ID (`svac_...`, that non-human identity) and the organization ID. The workspace ID is required as well when the rule covers more than one workspace.

**No refresh logic is needed.** The client has no API key, and the `client.messages.create` call looks like any other. The SDK puts the federated token on every request and reruns the exchange ahead of expiry. A hand-written call to the exchange endpoint belongs in debugging or in a language that has no SDK support.

**Requested change for production.** These IDs are hard-coded, which ties the image to one environment. The recommended production pattern is the zero-argument client, which resolves credentials from environment variables or the active profile:

```python
from anthropic import Anthropic

client = Anthropic()
```

Ship one container image everywhere and have each environment inject `ANTHROPIC_FEDERATION_RULE_ID`, `ANTHROPIC_ORGANIZATION_ID`, `ANTHROPIC_SERVICE_ACCOUNT_ID`, `ANTHROPIC_WORKSPACE_ID` and `ANTHROPIC_IDENTITY_TOKEN_FILE`.